**Q: What comes back when I create a batch? I'd like to validate the ID with a fixed-length pattern.**

Calling `POST /v1/messages/batches` in the Claude API returns a `MessageBatch` object. Its `type` field is always `"message_batch"`, and its `id` field is a string that uniquely identifies the object. An abbreviated example:

```json
{
  "id": "msgbatch_013Zva2CMHLNnXjNJJKqJ2EF",
  "type": "message_batch"
}
```

Avoid the fixed-length pattern. The format and length of IDs may change over time, so a check modeled on today's IDs could later reject valid ones. Store the `id` as a string without relying on its shape. To confirm what kind of object you received, compare `type` with `"message_batch"`.